**No permission prompts while a Claude Code skill renders**

While Claude Code renders a skill, it doesn't stop to ask for approval of the shell commands that the skill injects with `` !`<command>` ``. Your permission rules are consulted instead, once for every command and before that command runs. When a command falls under a deny rule, the invocation of the skill ends, and the text that appears is `Shell command permission check failed for pattern "..."`.